A probability, a set of key assumptions, a rationale and three per-share figures must accompany each of the optimistic, most likely and downside cases in the report. The figures are the discounted cash flow (DCF) value, the trading comps value drawn from comparable companies, and the target. The Bull Case and Bear Case each take 500-700 words, the Base Case 300-500, and a closing Scenario Comparison 200-300. Task 5 of the initiating-coverage skill in anthropics/financial-services names this whole section Scenario Analysis.